For a correction to improve Claude's help for a whole team in Claude Tag, say it in the public channel the team uses, where everyone in the channel gains from it. Preferences work the same way. Give Claude that feedback in a direct message (DM) and it affects nothing beyond your own DM, because learning from a DM remains with the person who holds it.